**Which MCP feature waits for the user to start it**

When an AI application is connected to a Model Context Protocol (MCP) server that offers a "Summarize my meetings" template, the template does not start on its own during a conversation. The person has to invoke it explicitly, for example through a slash command or a dedicated button if the application offers one. Explicit invocation in place of automatic triggering is what user-controlled means in MCP, and the feature with that control model is prompts.